Supported models for the Claude Files API include `claude-fable-5-2`, `claude-mythos-5-2`, `claude-opus-5-6`, `claude-sonnet-5-6` and `claude-haiku-5-5`. Earlier models are covered as well, among them `claude-haiku-4-5-20251001`, `claude-sonnet-4-6` and `claude-opus-4-5-20251101`. The Files API stores a file once so that requests can refer to it by `file_id`; a Messages request can use that reference when the chosen model supports the file's type.